**Q: Private Slack channel for claude-tag-oncall setup. OK or not?**

Use a public channel. The `oncall-init` skill of the claude-tag-oncall plugin, which runs when someone says "@Claude set up oncall", has to write the team's section into the oncall memory, the shared notes about each team's oncall that every channel reuses. From a private channel that memory is read-only, and setup asks the person to move. The plugin's README therefore says to run it in the team's oncall / monitoring channel, the standing channel where its alerts land, and to make sure that channel is a public one.